A grocery delivery app routes chats to different Claude models. Its developer keeps a hand-written guess about which ones can request a stock check and a price check in the same reply, and he wants the real list.

Requesting several tools in one response is parallel tool use on Claude Platform. These model IDs support it:

- Fable: `claude-fable-5-2`, `claude-fable-5-1`, `claude-fable-5`
- Mythos: `claude-mythos-5-2`, `claude-mythos-5-1`, `claude-mythos-5`, `claude-mythos-preview`
- Opus: `claude-opus-5-6`, `claude-opus-5-5`, `claude-opus-5`, `claude-opus-4-8`, `claude-opus-4-7`, `claude-opus-4-6`, `claude-opus-4-5-20251101`
- Sonnet: `claude-sonnet-5-6`, `claude-sonnet-5-5`, `claude-sonnet-5`, `claude-sonnet-4-6`
- Haiku: `claude-haiku-5-5`, `claude-haiku-4-5-20251001`

If his router sends simple chats to `claude-haiku-5-5` and hard ones to `claude-opus-5-6`, both routes use a supported model. He can drop his guesses and give both routes one handler that expects several `tool_use` blocks (individual tool requests) in an assistant turn.